**The interfaces for accessing Claude**

Anthropic's Claude can be reached through five interfaces. An interface, in this sense, is a point of access: the place where a person goes in order to use Claude. The five are:

1. Chat (claude.ai)
2. Claude for iOS
3. Claude for Android
4. Claude Desktop
5. Claude Console / API

The first of these, Chat, lives at the web address claude.ai. Anyone asking where Claude's Chat interface can be found needs only that address.

Two of the five serve mobile devices. Claude for iOS and Claude for Android are counted as two interfaces, one named for each mobile operating system, so mobile access to Claude is available on both platforms.

Claude Desktop is the fourth. It stands beside Chat and the two mobile apps as its own way of accessing Claude, and it has its own place in the list rather than being folded into claude.ai.

The fifth entry pairs two names, the Claude Console and the API (application programming interface). Together they count as a single item among the five, and that item is distinct from Chat, Claude for iOS, Claude for Android and Claude Desktop. A complete answer to the question "How can I access Claude?" therefore names claude.ai, both mobile apps, Claude Desktop and the Claude Console / API.